Writing a handover runbook for a dance studio's enrollment agent, a contractor wants a short procedure for the day the proxy log says `tls handshake failed`.

In MCP tunnels on Claude Platform (research preview), that line appears when Anthropic rejects the proxy's certificate during inner TLS, the TLS connection from Anthropic to the proxy. The runbook entry needs three checks:

1. **Signer.** The certificate authority (CA) that signed the certificate is registered with Anthropic for this particular tunnel.
2. **Name.** The certificate's Subject Alternative Name matches `*.<tunnel-domain>`, where `<tunnel-domain>` stands for the domain assigned to the tunnel.
3. **Date.** The server certificate has not expired.

The tunnel's certificate requirements hold the full validation rules, so the runbook can point there as the next step when all three checks pass and the handshake still fails.